**Q: Keep guessing wrong on imports for a Python self-hosted worker with a custom tool in Claude Managed Agents. Which modules do these pieces live in?**

`AsyncAnthropic` and the `beta_async_tool` decorator come from `anthropic`, `EnvironmentWorker` from `anthropic.lib.environments`, and the built-in toolset `beta_agent_toolset_20260401` from `anthropic.lib.tools.agent_toolset`:

```python
import asyncio
import os
from anthropic import AsyncAnthropic, beta_async_tool
from anthropic.lib.environments import EnvironmentWorker
from anthropic.lib.tools.agent_toolset import beta_agent_toolset_20260401


@beta_async_tool
async def get_order_status(order_id: str) -> str:
    """Look up an order in the internal fulfillment system by order ID."""
    return f"Order {order_id}: shipped"


async def main() -> None:
    environment_key = os.environ["ANTHROPIC_ENVIRONMENT_KEY"]
    environment_id = os.environ["ANTHROPIC_ENVIRONMENT_ID"]
    async with AsyncAnthropic(auth_token=environment_key) as client:
        await EnvironmentWorker(
            client,
            environment_id=environment_id,
            environment_key=environment_key,
            workdir="/workspace",
            tools=lambda env: [*beta_agent_toolset_20260401(env), get_order_status],
        ).run()


asyncio.run(main())
```

The decorated async function runs on the worker host. The key and ID come from `ANTHROPIC_ENVIRONMENT_KEY` and `ANTHROPIC_ENVIRONMENT_ID`. Before running this, create `/workspace` and declare `get_order_status` on the agent as a `custom` tool with the same name. Managed Agents is in beta.